# Decision guide: how employment-legal's `customize` skill routes a request

`/employment-legal:customize` belongs to the Employment Counsel plugin in the GitHub repository anthropics/claude-for-legal. It edits the practice profile, the plugin's stored settings. Three questions decide how the skill tells Claude to respond to a request.

**Has setup been completed?** Claude first reads `~/.claude/plugins/config/claude-for-legal/employment-legal/CLAUDE.md` and, one directory level up, `~/.claude/plugins/config/claude-for-legal/company-profile.md`. A missing plugin config, or one that still contains `[PLACEHOLDER]` values, means there is no profile to adjust yet. The scripted reply is: "You haven't run setup yet. Run `/employment-legal:cold-start-interview` first — customize is for adjusting a profile you already have."

**Does the change belong to the shared profile?** Company name, industry, jurisdictions, practice setting and stage are shared values. They are written to `~/.claude/plugins/config/claude-for-legal/company-profile.md`, and Claude must tell the user how far the edit reaches: "This change affects all 12 plugins — any plugin that reads your jurisdiction footprint now sees [new value]."

**Is the user asking to remove something?** Deleting a profile section is never allowed. When someone wants to "remove" a jurisdiction, Claude offers to apply this marker instead:

```
[Not currently staffed — retain rules for re-entry]
```

Claude also explains the consequence of the alternative: a jurisdiction set to `[Not configured]` loses its state-specific flagging.